**Q: Claude Code's `EnterWorktree` branches from my local HEAD, doesn't it? My unpushed commits aren't in the new worktree.**

It did so from version 2.1.128, but Claude Code 2.1.133 (May 7, 2026) added the `worktree.baseRef` setting, and its default changed the base back. The setting takes two values:

- `fresh`, the default, branches from `origin/<default>`, the remote's default branch.
- `head` branches from your local `HEAD`.

With `fresh`, commits that you haven't pushed are left out of new worktrees. To keep them, set `worktree.baseRef: "head"`. The setting governs worktrees created by the `--worktree` flag, by `EnterWorktree`, and for agent isolation, so it applies to all three kinds.